**Q: I'd like some of crm-autopilot's suggestions but not all of them. Is it accept-everything-or-nothing?**

No, approval can be selective. The cleanup example for crm-autopilot, in Anthropic's Small Business plugin, proposes four changes to the made-up HubSpot deal "Acme Q2 Expansion" (items 1, 2, 4 and 6), where item 4 moves the close date from May 15 to June 15. The user replies: "Yes to all except 4 — leave close date alone, she might be optimistic." The skill honors that exact selection. It logs the email and meeting, updates `hs_next_step`, creates and associates the new contact, and does not update `closedate`, the close-date property.